**Q: To keep transcripts tidy, my code strips last turn's injected nudge out of `messages` before each Claude API call. It's one short line. Can that really hurt prompt caching?**

Yes. Prompt caching on the Claude API matches the exact bytes of the prompt prefix, so injecting a reminder and removing it on the next request is a history edit. The cache misses from that position onward, however short the reminder was.

Some models add a second penalty. On Claude Fable 5.2, Claude Mythos 5.2, Claude Fable 5.1, Claude Mythos 5.1, Claude Opus 5.6, Claude Opus 5.5, Claude Sonnet 5.6, Claude Sonnet 5.5, and Claude Haiku 5.5, every thinking block after the edit is invalidated as well. Leave sent reminders in the history. A `role: "system"` message with `clear_at: "next_user_message"` (beta `mid-conversation-system-clear-at-2026-08-21`) expires without being deleted.